**We keep deny rules in our repo's `.claude/` settings, and our admins push managed settings too. Those still protect us when I run `claude-security` from the shell, correct?**

No, don't count on them. The Claude Security plugin's `claude-security` shell command doesn't load your repository's `.claude/` settings or hooks, which means the deny rules you wrote there have no effect on the scan. When the scan runs in the plugin's sandbox, your organization's server-managed settings for Claude Code don't apply either.

Adding `--no-sandbox`, which Windows requires, carries its own risk: the scan then runs in auto mode with your user's access, and the repository's deny rules still aren't loaded. The plugin's trust model, published in the `anthropics/claude-plugins-official` repository, is worth reading before you run it.